A warehouse assistant has to look up stock several times while answering, and staff should see its words appear live. The developer runs each lookup in her own code and assumes that this control means giving up live output.

Both are possible in the Anthropic TypeScript SDK with a manual agentic loop: a tool-use loop that combines `stream()` with `finalMessage()`. An agentic loop repeats requests to the Claude API while Claude keeps asking for tools.

Each turn starts with `client.messages.stream()`, and `stream.on("text", ...)` displays text as it arrives. `await stream.finalMessage()` then returns the complete `Anthropic.Message`, so the code can inspect the turn's `stop_reason` and any `tool_use` block without rebuilding them from fragments. When the turn calls a tool, the assistant runs the stock lookup and streams the next request with the result. Streaming supplies the display, and the final message drives the loop's decision.